A home-renovation estimator's agent should recall each contractor's preferred suppliers from one job to the next. The developer planned to run every session on company-owned machines, and he currently pastes last week's notes into each new prompt by hand.

He wants a memory store attached to his Managed Agents sessions, and on Claude Platform on AWS (Anthropic-operated, with AWS authentication and billing) that choice decides the environment type. Sessions on self-hosted environments cannot attach memory stores; the attempt is rejected at session create, so the failure appears up front. Sessions on cloud environments attach memory stores as usual. The estimator sessions that need the supplier notes should therefore be created on a cloud environment. Any session that stays on his self-hosted environment has to be created without a memory store.